**Display name or ID: which one do later calls use?**

Creating an external key for a customer-managed encryption key (CMEK) on Claude Platform returns a response such as `{"type": "external_key", "id": "ekey_<id>", "display_name": "<friendly-name>"}`. The display name echoes the label you supplied. The Admin API calls that validate the key and attach it to a workspace take the ID, so that is the value worth copying. Python SDK code reads it as `external_key.id`.

```python
print(f"id: {external_key.id}")
print(f"display_name: {external_key.display_name}")
```